**Field guide: Compliance API sessions by product, label, and lifespan**

Claude Enterprise organizations see two session families in the Compliance API. Each record's `product_surface` field names the product it came from.

**Local sessions** have IDs starting with `clls_`. They run on users' machines while the user is signed in with a Claude Enterprise account.

| Product | `product_surface` | Coverage |
| --- | --- | --- |
| Cowork in Claude Desktop | `cowork` | Stable |
| Claude Code (terminal, Claude Desktop, IDE extension) | `claude_code` | Stable |
| Claude for Microsoft 365 (Excel, PowerPoint, Word, Outlook) | starts with `office_agents` | Stable |
| Claude add-ins for Google Docs, Sheets, and Slides | starts with `office_agents` | Beta |
| Claude Science desktop app | `claude_science` | Beta |
| Claude in Chrome (classic side panel, scheduled shortcuts) | `claude_in_chrome` | Beta |

Anthropic holds local sessions for 6 years by default. A finite custom conversation retention period, if your organization set one, replaces that default. Organizations with HIPAA readiness enabled have a 30-day period, and for them the local endpoints return only Cowork and Claude Code sessions.

**Remote sessions** have IDs starting with `cse_` and a `product_surface` of `cowork_remote` (stable), `claude_tag` (beta), or `claude_projects` (beta). Anthropic holds these too, but no default retention period applies.

**OpenTelemetry logs**, available for Cowork and Claude Code, are outside this scheme. Neither ID prefixes nor `product_surface` values apply to them, and they live on your infrastructure under your own retention policies.

Cowork is the product to watch, because it appears in both families. A `cowork` session carries the local retention rules, while a `cowork_remote` session does not.